Priya runs operations for a small company on the Team plan. During outages her engineers watch Claude's replies arrive in Slack and wish they came quicker, and she has heard that the Claude Code users downstairs want the same thing. She assumes she needs to find two separate switches.

The feature she wants is fast mode. In Claude Tag, which is Claude working in Slack, fast mode gives a thread faster output at a higher cost per token. Claude in Slack and Claude Code share a single fast mode setting, so turning it on allows fast mode in both products at once. The setting is off by default on the Team and Enterprise plans, which is why nobody at her company has it yet. An Owner has to turn it on, and Priya should plan for both groups gaining access together.